The `CLAUDE.md` guide of the anthropic-sdk-python repository asks contributors to keep the docs accurate when the API changes, and it names what that covers: docstrings, `helpers.md` and `tools.md`. It adds that public docs are for users. For that reason they call the package "Anthropic SDK for Python" and leave out the repository's internal layout.